The first prototype of a museum's provenance-research tool traces paintings through auction records and letters on Claude Fable 5.2. Its developer has never specified how deeply the model should reason and wonders whether the prototype is running in some weak setting.

It is running at `high`. Effort is the parameter that controls thinking depth on Claude Fable 5.2, and `high` is the API default when a request sets no level. It is also the recommended place to begin, because most of the model's gain in capability is already present at that level.

Claude Fable 5.2 supports all five effort levels, so the developer can move in either direction later: `low` and `medium` sit below the default, and `xhigh` and `max` sit above it. For now, the team can build its test set of provenance cases and evaluate the tool at `high`.